**Changing one `output_config` subfield on a Claude fallback retry**

To alter a single `output_config` setting when a refused request is retried, name just that subfield; the rest stay as the request had them. Top-level fields work the same way: leave one out to keep it, set a value to replace it, set `null` to remove it. Repeat a change wherever it is needed, since each retry starts from the original request and ignores earlier entries. These rules govern entries of the client-side refusal fallback middleware (beta). When streaming, Ruby, Java, C# and TypeScript use just an entry's `model` and `speed`.